After a run of close calls around open trenches, a civil works manager wishes one request could gather the evidence, prepare the crew talk, draft the note to leads and hold time to check it all. Presien, which runs computer vision on heavy machinery, gave Claude almost exactly that job when testing against real worksite data. The prompt read: "Identify recent high-risk trenching detection events, then create a toolbox talk for site crews, save a draft email to site leads, and block tomorrow morning in my calendar to review before sending." According to Anthropic's case study, Claude executed the full sequence, reasoning across video, events, telemetry and policy documents. The prompt asked for the email to be saved as a draft, so a person would review it before sending.